A consultant has one afternoon on a client's site to stand up a proof of concept of Claude apps gateway on Google Cloud, so that the client's Claude Code users sign in centrally. To avoid losing the afternoon to missing access, he sends a checklist ahead:

- A GCP project with billing enabled, and permission to create the example's resources
- The `gcloud` CLI, authenticated with `gcloud auth login`
- Docker installed locally
- Access to the needed Claude models in Model Garden
- A Google Workspace OAuth 2.0 web-application client, since the example signs users in through Workspace
- A TLS hostname for the gateway, typically an internal DNS name pointing at the load balancer

If the client picks GKE over Cloud Run, he also needs `kubectl` and a GKE cluster on the gateway's VPC. He starts by setting the project and region once:

```bash
export PROJECT_ID=<your-project>
export REGION=us-east5
gcloud config set project "$PROJECT_ID"
```